**Q: I assumed republishing an artifact always moves it to the newest runtime. Is that so, and can I go back if an upgrade breaks my page? I'm on the TypeScript Agent SDK.**

Republishing doesn't upgrade by itself. The `Artifact` tool's `contract` field sets the runtime version that the published page runs against, and leaving it out keeps whatever version the artifact currently has. To upgrade, the call passes `"latest"`:

```json
{ "file_path": "page.html", "url": "<existing artifact URL>", "contract": "latest" }
```

Passing a specific version string pins the page to it, which is also how you roll back. You need Agent SDK v0.3.235 or later for `contract`. Publishing isn't available to API-key sessions, and the tool is off by default in Agent SDK sessions.